New to a media startup, Priya has inherited two jobs at once: plan a data layout for an upcoming feature and fix an older pipeline that has stopped updating. She has little experience with the framework and worries about beginner mistakes. The Pixeltable plugin in the Claude marketplace includes two specialist agents that match her two jobs. The Pipeline Architect designs Pixeltable schemas for multimodal machine learning pipelines, and the Debugger diagnoses pipelines that are failing or stale. According to the plugin's listing, both agents encode Pixeltable-specific best practices and anti-patterns, which are approaches to avoid, so that users steer clear of common pitfalls. Priya reaches the agents by asking in plain language, for example "debug why my computed column returns empty results".